**Hourly cost by project and model returns a 400**

*Hourly buckets worked when I grouped by project, so I assumed adding `model` was fine. Now the Usage and Cost Analytics API gives me a `400`. What changed?*

Adding `model` changed which limits apply. In the project reporting beta (header `analytics-usage-cost-2026-08-24`), a request that groups by project or project tag plus one or more other dimensions can't use a `time_bucket_width` of `1h` or `1m`.

What is supported is `1d`, or leaving the width unset. The range can then be at most 3 days, with up to 5 project tags in `group_by[]`.

Either switch to daily buckets or drop `model`. Any dimension besides `claude_project_id`, project tags, `cost_type`, and `token_type` triggers these stricter limits.